`track-my-trip`, a skill in the RailCore plugin for Claude, tracks an Indian Railways PNR with RailCore. Once a PNR is tracked, the person gets alerts when its status, chart or platform changes. The skill has two further functions: it can list the trips that the person is tracking, and it can stop tracking one of them.